**Q: How did the toml-to-TypeScript run in code-migration-kit-with-claude-code stop agents from making conflicting choices?**

Its Translation Rulebook (examples/run1-toml/RULEBOOK.md in anthropics/code-migration-kit-with-claude-code) opens with a meta-rule: "if two agents could answer a question differently, the answer goes in this file." Agents translating Python's toml 0.10.2 package are told to read the whole document before writing any code. They also cannot edit it as they work. The rulebook is read-only inside loops, so an amendment is queued and never self-applied. Queued changes are applied only at gates, by the human or the orchestrator, and they are recorded in an amendment log at the bottom of the file.